SEP-2127, titled "MCP Server Cards - HTTP Server Discovery", is an Extensions Track proposal for the Model Context Protocol (MCP). It was created on 2026-01-21 and reached Final status. The text is kept as a historical record of the design as accepted, so it does not reflect protocol changes made after finalization. For authoritative requirements, implementers consult the current MCP specification and its changelog.